**Tracking which stage a Zoom Windows Meeting SDK app has reached**

Two callbacks and three groups of calls carry a Windows app from launch to a live Zoom meeting with usable controllers. The calls are `InitSDK()` (UNINITIALIZED to INITIALIZED), `CreateAuthService()` with `SDKAuth()` (on to AUTHENTICATING), and `Join()` or `Start()` (leaving MEETING READY). The callbacks complete the waits: `onAuthenticationReturn` with `AUTHRET_SUCCESS` turns AUTHENTICATING into MEETING READY, and `onMeetingStatusChanged` with `MEETING_STATUS_INMEETING` turns JOINING into IN MEETING. The Zoom plugin in Anthropic's `knowledge-work-plugins` repository presents this model as the state machine in its Windows authentication guide.